**`audioOption.connect` in the Zoom Video SDK Windows samples**

`sessionContext.audioOption.connect` is set to `true` during session join in two Zoom Video SDK samples: the Win32 sample (line 489) and the C++/CLI wrapper (line 343). The production quality review in "UI Integration Guide for Zoom Video SDK Windows", part of the Zoom plugin in Anthropic's knowledge-work-plugins repository, rates this a medium-severity issue in both, because it may miss audio callbacks. The review recommends switching the option to `false` and calling `startAudio()` in the `onSessionJoin` callback.

```cpp
// BEFORE (current - problematic)
sessionContext.audioOption.connect = true;  // May miss audio callbacks

// AFTER (recommended)
sessionContext.audioOption.connect = false;
```